**The setting was changed, and the export was not**

At a film post-production studio, an administrator limits how long projects and artifacts are kept. The developer who exports editors' Cowork transcripts expects older conversations to drop out of the results, yet they are all still returned.

Those two periods have no effect on local sessions, the Compliance API's term for sessions that Claude Enterprise users run on their own machines. Only a finite custom conversation retention period set for chats or for all data replaces the default of 6 years from capture.

The control is in claude.ai, under **Organization settings**, on the [Data and privacy](https://claude.ai/admin-settings/data-privacy-controls) page. The period that counts belongs to the organization that ran the session. Once a chat or all-data period is set there, the local session endpoints stop returning activity older than it. Organizations with HIPAA readiness enabled have a 30-day limit instead of the default.